`model_usage` is the field holding token counts for one model inference call in Claude Managed Agents (beta). It is found on `span.model_request_end`, the span event (an observability marker) emitted when the call has completed. The matching `span.model_request_start` event indicates that the call has started. Java and PHP SDK code reads the field as `modelUsage`, while the C# and Go SDKs name it `ModelUsage`.